**Is it true that Lotte Homeshopping surveyed its shoppers about Moni and they were happier?**

The survey covered fashion partners, so it did not measure shoppers. Moni is Lotte Homeshopping's Claude-powered assistant for product partners, and it first focused on partners in fashion. According to Anthropic's case study, the survey of those fashion partners revealed reduced product launch timelines and increased partner satisfaction after Moni's introduction. The case study also reports a benefit for staff: the automation freed the quality assurance (QA) team to focus on complex cases, while partners received accurate, consistent information without delays.